Macrobond Assist, a plugin in the Claude marketplace that links Claude to licensed macroeconomic time series, takes requests written in plain language. According to its listing, the user describes what they want to investigate, and the plugin then does three things: it finds the relevant data, it shows where that data comes from, and it charts the data. The chart lets the user confirm that it is the right data before using it.